Before each board meeting, the executive assistant at a housing nonprofit puts together the same packet by hand, and funder updates follow on their own cycle. Building one of them with AI help would save a day once, but she wants the next one to appear without her starting over.

Scheduled tasks in Cowork address this. Cowork is Anthropic's way of handing work off to Claude, which returns a finished output. According to Anthropic's page for its "Cowork for Nonprofits" webinar, scheduled tasks turn a one-time build into a recurring one, "so board packets, funder updates, and monthly reports assemble themselves." The order of work is to build the deliverable once with Cowork and then put it on a schedule. The on-demand, one-hour webinar teaches how to do that.